Claude Academy's course on teaching AI Fluency presents four approaches for teaching the AI Fluency Framework. The linear approach goes step by step through the competencies, the non-linear approach moves flexibly between them, the focused approach dives deep into one competency, and the two-loops (loop-based) approach teaches nested strategic and tactical processes. Each approach offers a different entry point, suited to different student contexts and learning objectives.